**`BetaMemoryTool20250818ViewCommand` (Claude Platform, beta Messages API)**

`BetaMemoryTool20250818ViewCommand` is the `view` command of the memory tool in the beta Messages API. Its `path` string points to the directory or file to view. An optional second parameter, `view_range`, gives a line range for viewing specific lines. That range is an array of numbers with both its minimum and maximum length set at 2, so it holds exactly two numbers.

```json
{
  "command": "view",
  "path": "notes/plan.txt",
  "view_range": [1, 20]
}
```